# How to add a plugin folder to a running TypeScript Agent SDK session

An application built on the TypeScript Agent SDK (`@anthropic-ai/claude-agent-sdk`) can list plugin folders in the `plugins` option when it starts a query. A folder that wasn't on that list can still join the session later, through the `addPlugins` option of `reloadPlugins()`.

**1. Check versions.** `addPlugins` needs Agent SDK v0.3.301 or later and Claude Code v2.1.301 or later.

**2. Build the list.** `addPlugins` takes `SdkPluginConfig` entries, and each entry's `path` must be absolute.

**3. Call `reloadPlugins()` on the running query.** Here `q` is the object that `query()` returned:

```typescript
const result = await q.reloadPlugins({
  addPlugins: [{ type: "local", path: "/opt/my-app/plugins/reports" }]
});

console.log(result.plugins.map((plugin) => plugin.path));
```

One pass does two jobs: Claude Code loads the new folders and reloads the plugins the session already had.

**4. Decide about MCP servers.** The MCP servers of each added plugin connect as part of the load. To prevent that for one folder, set `skipMcpDiscovery` on that folder's entry.

**5. Confirm the load.** The logged array holds the install path of every plugin loaded when the call returns. A successful load puts `/opt/my-app/plugins/reports` in it. The plugin's commands show up in `result.commands`, and its subagents show up in `result.agents`.

**6. Leave the folder out of later reloads.** Once added, the folder belongs to the session. The next `reloadPlugins()` call refreshes it together with every other plugin, so you don't name it in `addPlugins` a second time.